A hotel chain's concierge chatbot lets each regional office pick its cloud, and the settings screen shows one model dropdown everywhere. The bot shortens long stays by summarizing early messages and resending the latest ones word for word. That technique is keep-tail compaction, a beta on the Messages API enabled with `compact-2026-09-04`, and a single dropdown misleads because the number of listed models changes by platform:

| Platform | Models listed |
| --- | --- |
| Claude API | 18 |
| Claude Models on Google Cloud (Google managed) | 17 |
| Microsoft Foundry (hosted on Anthropic) | 17 |
| Amazon Bedrock (bedrock-runtime) | 16 |
| Claude Platform on AWS | 14 |
| Amazon Bedrock | 11 |
| Microsoft Foundry (hosted on Azure) | 7 |

The developer should fill the dropdown per platform. An office on Microsoft Foundry (hosted on Azure) gets 7 choices, while one calling the Claude API gets 18.